**I spent an hour hunting for the bash and text editor beta headers to go with `computer_20250124`. What are they? I also can't find that version's fields.**

You can stop looking, because your request doesn't need them. When an earlier version of the Claude computer use tool shares a request with the bash or text editor tools, only the computer use tool requires a beta header. For `computer_20250124` that value is `computer-use-2025-01-24`; for the other earlier version, `computer_20251124`, it is `computer-use-2025-11-24`. Send it on every request. As for the fields, both versions are in beta, and their parameters are documented in the beta Messages API reference.